**Task-sized images on the Claude API**

Task-sized images are images sent to the Claude API at the resolution the task needs. Sizing them this way is one form of trimming, the removal of input the task does not use. It matters for latency because each uncached input token adds to time to first token (TTFT), the wait before a reply starts, on every call that sends it. The change alters what the model sees, so it is checked on an eval like any other input reduction.